**Q: Steps to upload a plugin in Claude for Government? And is there a save button afterward?**

As a tenant administrator or organization owner, open the **Plugins** card on the **Config** page of the admin portal, click **Add plugins**, and drop the file. A preview then shows the plugin's name, version and description, along with a **Runs code** marker if the plugin can run code on the member's machine.

For a skill or a single plugin package, choose its install behavior and click **Add plugin**. The install behavior is either **Auto-install**, which installs it on every member's Claude Desktop, or **Members choose**, which lets members install it themselves. No separate save follows the upload, because added plugins are saved at once.